**Can Claude just go find some nice stock photos for my Claude Slides deck? I assumed it would fill in the pictures on its own.**

Plan on supplying them yourself. Claude may not be able to find or create photos for you, so a Claude Slides deck depends on the images you provide. There are two ways to get them in. One is to attach the logos, product shots and photos you want to the conversation where you're building the deck. The other is to drop an image directly onto a slide by hand. For a product launch deck, that means gathering the company logo and the product shots and attaching them, instead of counting on Claude to source them.